# Questions and answers: what automation can read from the MCP Inspector

**How is an HTTP server addressed?** The MCP Inspector takes `--server-url` and `--transport`, where `http` selects Streamable HTTP and `sse` selects SSE. A header can be added when the server expects one:

```bash
mcp-inspector --server-url https://api.example.com/mcp --transport http \
  --header "X-Tenant: acme"
```

**What does the CLI's `--app-info` flag print?** It describes an MCP App, a Model Context Protocol tool that carries a UI widget:

```json
{
  "hasApp": true,
  "toolName": "get_pros",
  "resourceUri": "ui://pros/view.html",
  "csp": { "connectDomains": ["https://api.example.com"] },
  "permissions": { "clipboardWrite": {} },
  "prefersBorder": true,
  "resourceMimeType": "text/html;profile=mcp-app"
}
```

The `csp` and `permissions` values, and `domain` if the resource declares it, are read from the UI resource, since they do not live on the tool.

**Can the tool's full result be captured without a browser?** Yes. Pass the arguments as JSON and request JSON back:

```bash
mcp-inspector --cli --transport http --server-url https://example.com/mcp \
  --method tools/call --tool-name <tool> --tool-args-json '{"zip":"10001"}' --format json
```

**How does a script know the web UI has connected?** It polls `data-status` on `[data-testid="connection-status"]` instead of sleeping. The values are `disconnected`, `connecting`, then `connected` or `error`, with the explanation in `data-error-message`. The same element's `data-deeplink` is `parsed`, `rejected` for a refused deep link, or `none` when no deep link was supplied.

**And how does it know the widget is ready?** On the Apps screen, `[data-testid="apps-form"]` carries `data-app-status`. It begins at `idle`, passes through `loading`, and settles on `ready` or `error`. After an `error`, the cause is in `data-app-error`.